**Can my Managed Agents session use a memory store while running in my own sandbox?**

*I saw that memory stores and self-hosted sandboxes are both available for Claude Managed Agents on Claude Models on Google Cloud (Anthropic managed), so I planned to combine them in one session.*

That combination isn't supported on this offering. Memory stores (beta) and self-hosted sandboxes (beta) are each available for Claude Managed Agents on Claude Models on Google Cloud (Anthropic managed), but memory stores don't work inside self-hosted sandboxes there.

A session that needs a memory store should run in a cloud environment. Cloud sandboxes (beta) are supported on the offering, so choose the environment by what the session requires: any session that depends on a memory store goes in a cloud environment.